A parking payments app routes tester write-ups to an agent. Every session carries the same goal, "fixes the reported bug", and the developer's draft code creates the session with that goal and then posts the write-up in a later request.

The arrangement is backwards for Claude Managed Agents (beta). The goal is an outcome, sent as a `user.define_outcome` event with a rubric, and the agent starts working on receipt of it. A generally worded outcome like this one needs its input, so the tester's write-up travels as a `user.message`. The message comes first, the `user.define_outcome` comes second, and both sit in the same `initial_events` array, the list of events passed when the session is created.

This pairing is the only case where a `user.message` accompanies an outcome at kickoff. The array still accepts just one `user.define_outcome`, and it must have a `rubric`, or the create fails with a 400.